**Single-alert investigation with Claude Tag**

A single-alert investigation gives a first pass at diagnosing one alert. To start it, reply in the Slack thread where the alert landed and mention Claude Tag:

```text
@Claude investigate this alert: when it started, what changed around then, and what you'd look at first. Post findings here.
```

The prompt spells out what diagnosis means and where the result should go. Claude reads alert state through the channel's Monitoring connection, such as Datadog, Sentry or PagerDuty, which is required.